**When `execution_identity` is null**

`execution_identity`, the field that gives the IAM role a Managed Agents session (beta) on Amazon Bedrock runs as, is typed as optional and nullable. The null value has just one cause: the session was stored with no role. No request can create such a session, so a call to Create Session (`POST /anthropic/v1/sessions`) never produces one. A populated value has the form `{"type": "aws_role", "role_arn": "<role ARN>"}`.